Eedi's plugin in the Claude marketplace provides two tools, named `search_questions` and `get_questions`. Both appear under the Tools heading of the plugin's listing on claude.com, and they are the only tools shown there. The plugin as a whole is presented as a way to access Eedi's math questions, which the listing calls Diagnostic Questions, after it has been added to Claude.